A reader opening a case timeline can learn its provenance from a few lines at the top: the matter slug, whether it was built in matter or documents mode, the build date, the number of documents used, and how many entries carry each significance tag (🔴, 🟡, ⚪). The same block states the pivot fact in one sentence and gives the privilege posture as A-cleared, B-mixed or C-aborted. A count of 🔒 privilege-flagged entries shows up solely under B-mixed. These fields form the working chronology header in `/chronology`, from the litigation-legal plugin in Anthropic's claude-for-legal repository.